**I'm new to EULER and mostly care about deals and money. Which of its Claude plugin tools should I be looking at?**

Five tools in the EULER plugin for Claude relate to deals and finances. On the deal side, the plugin includes `get_search_deals` and `manage_deals`. The financial ones are `charges_lookup`, `company_invoices` and `commissions`. EULER is a Claude marketplace plugin for managing a partner program and accessing a Partner Data Lake, and its listing names deals and commissions among the subjects on which it gives "instant actions and answers" with no dashboard required. The listing also says that partners can register deals and access live data on their payouts.